A mattress retailer wants a written comparison of what rivals charge. The developer has a task sentence and a list of pass criteria, and needs to hand both to an agent run with room for five rounds of work.

Claude Managed Agents takes these in a `user.define_outcome` event, which starts a session on one deliverable that the harness grades against a rubric. In the TypeScript SDK it goes through `client.beta.sessions.events.send` (beta namespace). The `description` states the task, `rubric` holds the criteria as text, and `max_iterations` is set to 5.

```typescript
const STARTER_RUBRIC = `- Every claim cites a source URL
- Includes a summary table with one row per competitor
`;

await client.beta.sessions.events.send(session.id, {
  events: [{
    type: "user.define_outcome",
    description: "Write a competitor-pricing report as report.md",
    rubric: { type: "text", content: STARTER_RUBRIC },
    max_iterations: 5,
  }],
});
```

Since prices are read live, the agent needs `web_search` and `web_fetch` enabled.